Priya runs a two-person software shop and has started building workflows with the Output SDK. She already does most of her coding in Claude Code and wants an add-on made for this kind of work, so she browses the Claude marketplace to see whether one exists.

The entry she needs is Output.ai. The marketplace lists it as a plugin with the label "Workflow development tools", and the listing describes it as a workflow development toolkit for Claude Code. According to that listing, the plugin bundles three kinds of things: specialist agents, slash-command skills, and a hook that loads the conventions of the Output SDK when a session begins. Priya can find it at claude.com/marketplace/plugins/outputai, where the page also links to the plugin's source.